A product analyst at a meal-kit company has finished a churn study and wants a second pair of eyes before it goes to the leadership team. Nobody on her team is free to read it.

The validate-data skill is built for this. It belongs to the Data Analyst plugin in Anthropic's anthropics/knowledge-work-plugins GitHub repository, a plugin designed primarily for Cowork that also works in Claude Code. The skill reviews an analysis for accuracy, methodology and potential biases before stakeholders see it, and it produces a confidence assessment along with suggestions for improvement.

She installs the plugin:

```
claude plugin marketplace add anthropics/knowledge-work-plugins
claude plugin install data@knowledge-work-plugins
```

Then she runs the command, putting her churn study in place of the argument:

```
/validate-data <analysis to review>
```